A technical writer trimming the onboarding guide tests a plugin install on a machine with no SSH key. From the shell, `claude plugin install` succeeds and prints `SSH not configured, cloning via HTTPS`, so he deletes the line about an environment variable. Soon new staff report that installing from `/plugin` inside Claude Code fails.

The two paths differ for a plugin with a `github` source. The shell command can fall back to HTTPS on its own, which is what he saw. Installs and updates started from `/plugin` inside a session do not fall back, so they fail for users who have no GitHub SSH key. The guide needs the instruction restored, even though his shell test passed:

```
CLAUDE_CODE_PLUGIN_PREFER_HTTPS=1
```